A wedding planner's technical partner configures an agent that can take actions through connected tools. The planner insists on seeing certain actions herself before they happen, and the partner is tempted by a setting that lets the server decide.

Claude Managed Agents has three permission policy types: `always_allow`, `always_ask` and `auto`. Under `auto`, the server evaluates each call and then runs it, denies it, or pauses for approval. A call can therefore go through with no person looking at it.

The launch-your-agent skill's API reference warns that `auto` is not a human checkpoint and says to keep `always_ask` on anything a person must review. For the actions the planner cares about, her partner sets the tool's policy this way:

```json
"permission_policy": {"type": "always_ask"}
```